A publishing house has two clusters hosting manuscript-tracking tools that editors want Claude to use. The developer wants both to rely on one certificate authority (CA) that she creates, but she has no wish to renew server certificates by hand.

The "your own CA" option for MCP tunnels in Claude Enterprise splits the work that way. She creates the CA, and an Owner or Primary Owner adds it in claude.ai. The CA key is in the deployment. The setup component of the tunnel stack, the tunnel software running in her clusters, issues and renews the server certificate.

The stack needs a connect token but no setup token and no access to `api.anthropic.com`. This option stops fitting if the CA key must stay out of the deployment or if she deploys with `kubectl apply` or Kustomize. Those cases require her own server certificate.